**An empty string is kept, a number is refused**

If the Activity Feed of the Claude Compliance API serves an Access Transparency event with `"user_profile_id": ""`, the rebuilt transparency log entry (the leaf; the log is in beta) contains that key with its empty value. A truthiness test that skips empty strings would wrongly drop it. If the same key arrives as `42`, `true`, or `{}`, the verifier rejects the whole event, because only a string or `null` is acceptable there. These two behaviors, copying any served string as is and refusing other JSON types, apply to every optional leaf field.